A network engineer kept `allowedEgressHosts` very short for Claude Desktop on third-party (3P), yet his logs show laptops contacting Git hosts, `downloads.claude.ai` and `api.anthropic.com` during Code sessions. He wants to know what makes those calls.

Automatic plugin updates by Claude Code account for such traffic. Claude Code fetches each marketplace from the marketplace's own host, with the user's Git credentials. When a marketplace names another host for a plugin's files, the files come from that host. Anthropic's official marketplace comes from `downloads.claude.ai`, or from GitHub if that request fails, and Anthropic's list of plugins is read from `api.anthropic.com`.

Shortening the list further won't help, because Claude Code makes these requests outside the sandbox and `allowedEgressHosts` doesn't limit them. To stop the plugin updates, he sets `disableAutoUpdates` or `disableNonessentialTelemetry` to `true`, or `userPluginMarketplacesEnabled` to `false`, each with its own side effect.